Adaptive thinking accepts mixed conversation histories in the Claude API. An assistant message that has no thinking block, the block type that holds Claude's reasoning, is valid in a request that uses it. This covers history generated by a model that didn't think and history generated under a setting that didn't think, so those older messages can be sent as they are.